**Looking for a way to test the key before attaching it**

An administrator on Claude Platform on AWS who searches for a button to check a customer-managed encryption key (CMEK) in advance won't find one, because **Verify** isn't offered there. Any fault in the key stays unnoticed until the moment it is attached to a workspace. If that attempt fails, repair the underlying problem first. The control that repeats the attempt is **Save**.